Picture a platform with two workspaces for its Claude traffic and an end customer who wasn't eligible for Enterprise Frontier Safeguards (EFS). If that customer's request went to the wrong workspace, EFS would apply to it like any other request sent there, and its safety data would sit in the platform's bucket. The one to avoid, without exception for customers who lack EFS, is the workspace with EFS on.